**Ruling out your own code after a thinking-block failure**

Preserved thinking failures on the Claude API such as rewritten tool results or stripped reminders leave a visible difference between requests. If a block was dropped or a 400 came back, yet comparing the pair turns up no diff and the digests are equal, there is no harness bug to fix. Collect the request id and pass it to Anthropic. The diagnosis for such a pair carries no `pattern` at all.